Sales teams looking for prospects or generating leads, and recruiters sourcing candidates, can get people search and contact enrichment inside Claude from a marketplace plugin. Working from a CRM list or a LinkedIn URL, it returns B2B contact data, company data, funding information and job changes. On claude.com, the Claude marketplace lists this plugin under the title Crustdata: B2B Contacts, Prospecting & Recruiting.